**The `span.model_request_end` branch in Python**

`span.model_request_end` follows each model request on a Claude Managed Agents (beta) stream and means no further deltas are coming. Any entry still in the client's `previews` map at that point never received its buffered `agent.message`, which can happen when a turn errors or is interrupted. The handler closes them all:

```python
if event.type == "span.model_request_end":
    for event_id in previews:
        print(f"span.model_request_end  closing preview for {event_id}")
    previews.clear()
```